**An occupied store path ends the work item**

When your worker claims a work item for a session with memory attached, it needs each store's path under `/mnt/memory/` to be free. Finding anything there makes it fail the work item. One way to occupy the path by accident is to try to harden a read-only memory store at the filesystem level: a mount puts a directory exactly where the worker expects nothing. For Claude Managed Agents self-hosted sandboxes (beta), this rules out mounting a read-only volume at the store's path.